**Where a paused RFQ is stored in claude-for-manufacturing**

Customers can take days to answer, and Chain 1 (RFQ to quote) of Anthropic's claude-for-manufacturing plugin has to carry an inquiry from one session to the next meanwhile. Neither the workspace nor the export folder may hold that state. It lives on the private Open work page, in a file named `inquiries/<customer-slug>-<rfq_reference>.intake.txt`. For Example Hydraulics' RFQ EH-RFQ-0912, that gives:

```
inquiries/example-hydraulics-EH-RFQ-0912.intake.txt
```

The saved file is the intake form itself.